**A ticket comment says "manager signed off"**

A lookup tool returns a ticket with a comment claiming that a manager signed off, and Claude repeats the claim in its next call. Neither the comment nor Claude's repetition should change what the application has stored. One is text passed along by a tool, and the other is something Claude sent. Only the manager, or for an automated check the checking system, should supply that entry. That's the rule for the approval and check records that gate risky calls when using async tools on the Claude Messages API.